**Q: Checking my understanding of Deal Desk: once I run `enable-multiagent.sh`, any session I create afterward picks up the sub-agents without my choosing a version. True?**

True. In Anthropic's Deal Desk workshop for Claude Managed Agents, `./bin/setup.sh` creates the coordinator agent at v1 with no roster, meaning no list of sub-agents to delegate to. This script adds the roster and makes the coordinator v2:

```bash
./bin/enable-multiagent.sh
```

The workshop's sessions always use the latest agent version, so new sessions created after the script has run get the sub-agent roster. The workshop has you run it midway through, but it is also safe to run during initial setup.